**Q: Claude Sonnet 5.6 is $2 per million input tokens and Sonnet 4.6 is $3. So moving the same documents over cuts my input bill by a third?**

Probably by less, because the token count changes too. A tokenizer splits text into the tokens that you pay for. Claude 4.7 and later models, which include Claude Sonnet 5.6, use a newer one, as does Claude Mythos Preview. It yields approximately 30% more tokens for identical text than the previous tokenizer, which Claude Sonnet 4.6 and earlier models use.

Text that counts as 1,000,000 tokens on Sonnet 4.6 ($3) would be roughly 1,300,000 on Sonnet 5.6 (about $2.60). Treat that as an estimate, since the exact increase depends on content and workload shape. The newer tokenizer also contributes to those models' improved performance across a wide range of tasks.